**`MCP_AUTO_OPEN_ENABLED` (MCP Inspector Web client)**

`MCP_AUTO_OPEN_ENABLED` controls whether the Web client of the MCP Inspector, the testing and debugging tool for Model Context Protocol (MCP) servers, opens the browser on launch. Normally `npx @modelcontextprotocol/inspector` prints a URL and opens it in the browser. That URL carries an API token that belongs to the particular launch. Setting `MCP_AUTO_OPEN_ENABLED=false` stops the automatic opening.

```bash
MCP_AUTO_OPEN_ENABLED=false npx @modelcontextprotocol/inspector
```